**Q: Once the growth-pulse skill has colored a metric green, yellow or red, what is it supposed to report?**

The thresholds file of the growth-pulse skill, in Anthropic's small-business plugin, says: "Thresholds set the status color. They do not write the finding." The cutoffs are for deciding what deserves attention, and the next step is to go look at why. The file illustrates this with a pair of examples. "Win rate is yellow" is not useful. "Win rate fell to 14% from 22%, and the drop is entirely in leads from the trade show list" is useful. The second version gives the size of the drop and traces it to one specific group of leads.